Every platform that lets a Claude Managed Agents session keep a conversation going during slow tool calls offers that ability as a beta. This holds for Claude Models on Google Cloud (Anthropic managed), Claude Platform on AWS, and the Claude API alike. The ability is called async tools, and because of its Beta status, a developer's requests have to carry a beta header. The required one is `managed-agents-2026-04-01`, and its value is the same on each of the three platforms.